`inImmersive`, `inCamera`, `inCollaborate`, `inPhone` and `inChat` are Zoom Apps SDK running contexts, values of `configResponse.runningContext` that say where an app is running. The zoom-apps-sdk skill in the partner-built Zoom plugin (Anthropic's knowledge-work-plugins repository) lists them alongside `inMeeting`, `inMainClient` and `inWebinar`. `inImmersive` is Layers API full-screen custom rendering, `inCamera` is camera mode's virtual camera overlay, `inCollaborate` is the shared state context of Collaborate mode, `inPhone` is a Zoom Phone call app, and `inChat` is the Team Chat sidebar.